**How a modern MCP resource subscription is requested and confirmed**

A resource subscription on a modern-era MCP connection (protocol revision 2026-07-28) counts as confirmed once the server sends `notifications/subscriptions/acknowledged`. What the server acknowledges is a request with a filter: `resourceSubscriptions`, plus the applicable `*ListChanged` opt-ins such as `resourcesListChanged`. If you click **Subscribe** on a resource in the MCP Inspector and expect the legacy `resources/subscribe`, you will find a different method in the traffic on this era. The Inspector sends `subscriptions/listen`.